Litigation practices process huge volumes of unstructured material on tight timelines, says Anthropic's guide "Claude for the legal industry," and Claude can shorten their review cycles and improve consistency. The illustrative uses it lists are discovery document review and privilege coding, deposition preparation and witness summaries, brief drafting and citation checking, pleadings analysis and motion drafting, and expert report review.